**When to use Claude Code's replacement flags**

`--system-prompt` and `--system-prompt-file` replace Claude Code's default system prompt. They suit tasks whose surface, identity, or permission model differs from Claude Code's, like a non-coding agent in a pipeline that no human watches.

```bash
claude --system-prompt-file ./custom-prompt.txt
```

Replacement removes the whole default prompt, and that includes the tool guidance and safety instructions. Whatever the task still needs from those becomes your responsibility.